**Q: scVI differential expression table: which columns and cutoffs pick out the significant genes?**

Two conditions are combined in the scRNA-seq integration reference of the scvi-tools skill, part of Anthropic's bio-research plugin. A row of the differential expression results is kept when its `is_de_fdr_0.05` column is True and the absolute value of its `lfc_mean` column is greater than 1. Both must hold. Because the absolute value is used, an `lfc_mean` below -1 passes just as one above 1 does. The reference then prints the first 20 remaining rows.

```python
de_results = model.differential_expression(
    groupby="cell_type",
    group1="T cells",
    group2="B cells"
)

de_sig = de_results[
    (de_results["is_de_fdr_0.05"] == True) &
    (abs(de_results["lfc_mean"]) > 1)
]

print(de_sig.head(20))
```